San Francisco never appears in the question "What should I pack for Lands End today?", yet it is the argument that `claude-opus-5-6` supplied to the `get_weather` tool in a Claude Messages API example. Claude writes the argument values for a tool call itself. They arrive in the response's `tool_use` content block, where `name` identifies the tool and the arguments are found in the `input` object:

```json
"input": { "city": "San Francisco" }
```